**Design Note: Channel Ownership of Routines in Claude Tag**

A routine in Claude Tag is a piece of recurring work that Claude runs on a schedule, with no @Claude mention needed for each run. One person writes the message that creates it, but the routine belongs to the channel. Three behaviors follow from that arrangement.

**Results are shared.** Every routine posts in its channel, where all members can see the output.

**Control is shared.** Any member of the channel can list the routines or change them. Changes are made in ordinary language. To alter or pause a routine, a member describes what should happen, as in "pause the Monday digest until I say I'm back." To end one, a member names it, as in "stop the Friday status."

**Routines outlast their creators.** When the person who set up a routine leaves the channel, or leaves the organization altogether, the routine continues on its schedule. Whoever remains in the channel can pause it or stop it.

Consider a project lead who created a Monday digest and a Friday status post in the team's channel, then moved to another team and left the channel. Both routines go on posting for the people still there, and nobody has to recreate them. If the team later decides that the Friday post is unnecessary, any remaining member can tell Claude to stop the Friday status, without contacting the former lead.

The same design carries a caution: a departure does not end a routine. One that is no longer wanted keeps running until someone in the channel pauses or stops it.